**Code review: the split and the headline in a hillclimb harness**

This Python change prepares an eval for a hillclimb, the round-by-round tuning of a Claude prompt against a train set with a held-out test set. The variable names belong to the team's own harness.

```python
ranked = sorted(cases, key=lambda c: baseline_score[c["id"]])
train, test = ranked[:30], ranked[30:]

headline = results["aggregate"]
```

**Comment on the split.** Sorting by baseline score puts the 30 worst cases into train. The analyzer, which reads train results and proposes fixes, will then meet only pathological cases and will tune for the tail. Those cases will also drift upward on re-run through regression to the mean, with no real improvement behind the gain. If this merges, expect train to climb nicely while the held-out set stays level. Please sample at random within each `tags[0]` group, so that both halves come from one population:

```python
import random
from collections import defaultdict

groups = defaultdict(list)
for c in cases:
    groups[c["tags"][0]].append(c)

train, test = [], []
for group in groups.values():
    random.shuffle(group)
    half = len(group) // 2
    train += group[:half]
    test += group[half:]
```

The half-and-half ratio here is only illustrative. The requirements are randomness, stratification and no use of baseline score.

**Comment on the headline.** The reported number is read from an aggregate field, and that field should not be trusted. Confusing a mean with a sum, or a per-rep figure with a per-case figure, produces breakthroughs that never happened. Please recompute the number from the raw per-case `grade` values and report that result.